Tomás, a developer supporting a finance department, worries that connecting a large accounting toolset to Claude will fill up the context, the working space the model has for a conversation, with tool descriptions before any real work starts.

The Jaz Accounting plugin's Claude marketplace listing describes a design meant for this. According to the listing, all 358 of its operations are reachable, but the extension does not load them all at once. It lists 3 meta-tools and loads the operations needed for a task on demand. The listing puts the resulting cost at about 600 tokens of context instead of 78KB. For Tomás, the claim means that the full range of 358 operations stays available while only 3 meta-tools are listed up front.